**Changing a busy background session mid-turn**

Waiting for a turn to finish stopped being necessary on October 5, 2026, for anyone adjusting the model, effort or name of a busy background session. Claude Code 2.1.290 made these adjustments immediate, and no confirmation is shown first. The behavior covered three commands issued from `claude agents`, which were `/model`, `/effort` and `/rename`.